**Three writes, far below the limit, and one fails**

Setting an organization-wide installation setting and two group settings on one plugin simultaneously is only three requests against a limit of 60 writes per minute, yet some may be refused. Rate limits are not the cause; simultaneous installation-setting writes to the same plugin are. In the Plugins API for Claude Enterprise, queue such writes so that each plugin has one in flight. The refusal is recognizable as a `503` carrying `x-should-retry: true`, and resending after a second or two is safe.